TypeScript code that runs in a browser and calls the Claude API directly needs each request to carry `anthropic-dangerous-direct-browser-access: true`, since the API accepts cross-origin (CORS) requests only with that header. The Claude TypeScript SDK can send it for you. Two cautions come first: users of the page can read the API key, which is acceptable only in some cases, and organization or workspace settings that block browser requests still block them. The SDK sends the header once you set `dangerouslyAllowBrowser` to `true`.